**Which jobs leave the parking garage's server?**

A parking operator's Claude agent does two kinds of work. It runs scripts over occupancy files, and it calls the operator's own function that updates the "spaces free" sign at the entrance. The developer is moving the agent to hosted infrastructure and asks whether both kinds go along.

Claude Managed Agents (beta, header `managed-agents-2026-04-01`) splits execution by tool type. Built-in tools, enabled with `{"type": "agent_toolset_20260401"}`, run on their own inside the session sandbox, so the scripts and file work need no client code.

The sign function is a custom tool. It is declared on the agent with JSON Schema, and it continues to run on the operator's side. The trigger changes: the client no longer scans `tool_use` blocks in a request loop. It watches the session's event stream, runs the function when an `agent.custom_tool_use` event arrives, and replies with `user.custom_tool_result`.